**Q: I switched off "Allow members to add previous Claude Science app work," so our team's projects from the old app can't end up anywhere else in Claude, right?**

No, the setting is narrower than that. It controls what members can add to your organization. It doesn't stop a member from adding your organization's standalone Claude Science app work to another organization or account that they use. A scientist who also has an individual plan, for example, isn't blocked by your setting from adding the work there. Once a copy lands in that other organization or account, it follows that destination's settings and not yours. Separately, some organizations' work can't be added to another organization at all, but turning this setting off isn't what provides that restriction.